Tomás coordinates interviews for an oral history project. His bot normally captures the live audio and video streams, but in one Zoom meeting that was refused and he came away with nothing. He wants some kind of recording whenever one is possible.

The Zoom plugin's Meeting SDK bot guide for Linux describes a fallback for when raw recording fails. The function `startRecordingWithFallback` gets an `IMeetingRecordingController` from `meetingService->GetMeetingRecordingController()` and tries three methods in a fixed order. Raw recording, which opens access to the audio and video data streams, comes first. Local recording to a file is second, and Zoom cloud recording is third. The function returns as soon as one method starts and logs which one is in use. If none succeeds, it writes an error:

```cpp
cerr << "[RECORDING] All recording methods failed" << endl;
```